`awsAuthRefresh` is a Claude Code setting that holds a login command for AWS. On Claude Platform on AWS, when SSO credentials expire in the middle of a session, Claude Code re-runs this command and retries instead of failing. It also runs the command at startup when it can't validate the existing AWS credentials. The setting goes in a settings file such as `~/.claude/settings.json`:

```json
{
  "awsAuthRefresh": "aws sso login --profile my-profile"
}
```